`platform_telemetry_destination_created` and `platform_telemetry_destination_updated` are activity types in the Activity Feed of the Claude Compliance API. They concern telemetry destinations and record each destination's URL. Since December 16, 2026, the recorded value contains only the scheme, the host, and any port, as in `https://collector.example.com`. Activities that were recorded before this change keep the whole URL.